A hotel booking site answers guest questions with Claude from a PHP backend. The team decides that all its services should move to Claude API version `2026-10-21`. The backend's dependency file shows a release of `anthropic-ai/sdk` from before 1.0.0, and the developer wants to know which release gets there.

Version 1.0.0 of the Anthropic PHP SDK is the first to use `2026-10-21`. An API version accompanies every request to the Claude API, and this SDK uses the one that was current when its major version was released. Because 1.0.0 is the first release on that API version, the site's pre-1.0.0 install is not using it.

The developer's task is a major version upgrade of the SDK to 1.0.0. Anthropic's guide "Migrating to API version 2026-10-21" describes how to carry out the upgrade.